**Tools named for CMS, forms, localization and webhooks**

Someone scanning the Claude marketplace for tools named after CMS content, analysis, forms or localization will find `data_cms_tool`, `data_analyze_tool`, `data_forms_tool` and `data_localization_tool` in a single listing. Beside them sit `data_agent_instructions_tool`, `data_comments_tool`, `data_enterprise_tool`, `data_scripts_tool`, `data_sitemap_tool`, `data_sites_tool` and `data_webhook_tool`. The listing that holds all eleven is the Webflow plugin for Claude, which has 24 tools in total.